**The Inference hooks `tool_use` block**

A `tool_use` block records a tool call in the transcript that Inference hooks (Claude Enterprise only) send to your AI security server. Its fields are:

- `id`: the identifier that the matching tool result references.
- `tool_name`: the tool's name.
- `input`: the arguments the model passed to the tool.
- `tool_info`: an object saying who runs or provides the tool.

`tool_info` is present only on a tool call frame, the request sent before a response's tool calls run when **Validate tool calls** is on. On other frames the field is left out, and it is never `null`.